League delivered one customer implementation two months ahead of schedule with Claude, according to Anthropic's case study on the healthcare company. League also designed and built a working demo agent in days for a health plan that needed a more streamlined way to coordinate non-emergency medical transportation across tens of thousands of member requests. CTO Dan Galperin said, "Before, we would show up with a PowerPoint or a Figma prototype. Now we're showing up with the working prototype."